# Worked Example: One Liquid Handler Transfer in ASM

This example follows the field classification guide of the instrument-data-to-allotrope skill, part of the Bio-Research plugin in `anthropics/knowledge-work-plugins`. The goal is to express a 26 μL liquid handler transfer in the Allotrope Simple Model (ASM).

**A first attempt.** The transfer involves two operations, an aspirate and a dispense, so each one is written as its own record:

```json
[
  {"measurement identifier": "OP_001", "transfer type": "Aspirate", "volume": {"value": 26, "unit": "μL"}},
  {"measurement identifier": "OP_002", "transfer type": "Dispense", "volume": {"value": 26, "unit": "μL"}}
]
```

The guide labels this wrong. For liquid handlers, a measurement represents the complete transfer, aspirate and dispense together.

**Pairing the operations.** The guide's logic has five steps:

1. Match each aspirate operation to a dispense operation by probe number.
2. Create one measurement for every matched pair.
3. Record the aspirate location in `source_*` fields.
4. Record the dispense location in `destination_*` fields.
5. Include both `aspiration volume` and `transfer volume`.

**The corrected record.**

```json
{
  "measurement identifier": "TRANSFER_001",
  "sample document": {
    "source well location identifier": "1",
    "destination well location identifier": "2",
    "source well plate identifier": "96WP001",
    "destination well plate identifier": "96WP002"
  },
  "aspiration volume": {"value": 26, "unit": "μL"},
  "transfer volume": {"value": 26, "unit": "μL"}
}
```

**Why the locations sit where they do.** ASM uses nested documents to group fields semantically. Sample IDs, locations and plate identifiers describe what was measured, so the four source and destination fields go in `sample document`. Settings, parameters and techniques, which describe how the instrument operated, would go in `device control aggregate document`, and non-standard vendor fields that don't map to ASM would go in `custom information document`.